**Images and PDFs by URL from Java**

Supplying an image or a PDF by URL became possible for Java developers on February 27, 2025, through URL source blocks. From the same date, a client call with no required parameters could be made without passing a params object at all. The release of the Anthropic Java SDK (anthropic-sdk-java) that introduced these two changes was 0.5.0.